**Q: Which tools in the Dext connector for Claude deal with clients, staff and practice data rather than tax or ledgers?**

Fourteen of the tools named on the Dext connector's Claude marketplace listing fall into this client, practice and account group:

- `check_account_config`
- `client_access`
- `client_list`
- `client_managers`
- `client_users`
- `colleague_time_spent`
- `get_client_activity`
- `get_client_stats`
- `organisations`
- `practice_users`
- `list_checks`
- `list_flows`
- `list_insights`
- `submit_feedback`

The connector brings practice data from Dext, a bookkeeping automation platform, into Claude. According to the listing, every tool is read-only, and access follows each user's existing Dext permissions.